The first response to a Safety Case is the one Anthropic counts, and it may arrive either through the beta Safety Cases API or as a file. What happens to a later request depends on its content. An identical response gets a 200 and alters nothing, which makes retries safe. Any other valid response to the closed case gets a 400 error whose `error.details.error_code` is `case_closed`.